Jamf's self-evaluation skill in Claude Cowork took under 45 minutes to build, according to Nick Benyo, a Software Engineer at the company. He described it to Anthropic as a conversational UI with branching logic, role-based filtering, Jira integration, progress tracking and structured file export. For comparison, he said that something comparable at a previous employer took a full team and three months of build time.